**Some of our memory entries are hand-written team rules. Can I ask a dream to leave them be?**

Yes, that's one of the intended uses of `instructions`, an optional field you set when creating a dream (`Instructions` in the C# and Go SDKs). A dream is the Claude Managed Agents job, currently in research preview, that synthesizes a new memory store from an existing store and past sessions.

The field takes high-level guidance of three main kinds: content to preserve unchanged, such as your team rules; a focus area, such as coding-style preferences; and output conventions to apply across the whole store. It's applied throughout the pipeline, shaping what gets read closely, what gets merged or dropped, and how the output store is structured.